# Decision guide: is this CAISey answer about the right household?

Anthropic's Claude for Financial Advisors plugin has Claude check the identity in each answer from CAISey, CAIS's assistant, before using it. The rules are in `providers/cais/ask-caisey.md`. Wherever names are compared below, differences of case, spacing and punctuation are ignored, as are a leading "the", the word "household" and a middle initial, so "the Vasquez household" equals "Vasquez Household".

**Did the question name a household?** If it did not, there is no household to check, and the answer concerns the fund or topic that was asked about.

**Is this the opening answer in the thread?**

- It names exactly one household, the one asked about: the check passes. When the subject is an account, the answer must also name that account, in the household it names.
- It says it found none by that name: the status is `NOTHING FOUND`.
- It names another household, or gives figures without naming one: the status is `IDENTITY MISMATCH`.

**Did CAISey list several households and ask which is meant?**

- None of them matches, or more than one does: Claude asks nothing more and returns `IDENTITY MISMATCH` with every household CAISey listed.
- CAISey asks a second time after Claude's reply: Claude returns `IDENTITY MISMATCH` with what was listed, since a read replies once in a thread and never twice.
- Each other household on the list is named in `notes` as CAISey wrote it, as in "CAISey also listed: Isabel R. Vasquez."

**Is this a later answer in the thread?** The thread's household carries forward. If the answer names a household, it must be the same one. A different name means `IDENTITY MISMATCH`, and Claude asks nothing more.